# How to prepare test access for Verified review of a Claude connector

Connectors in the Claude directory can have a Community listing or a Verified listing, and the two differ in what a developer must prepare. These steps apply to a developer whose MCP server is about to be submitted.

**1. Decide whether you need a test account at all.** A Community listing needs none. Verified review includes a hands-on test, so if your connector requires users to sign in, a reviewer needs a way in.

**2. Create a test or sandbox account.** Set it up before the request arrives. Don't use an account that belongs to a real customer.

**3. Populate it with sample data.** An empty account leaves a reviewer with little to try. Reviewers should be able to exercise real functionality, which means three things:

- listing real records
- searching real data
- running your write tools against real resources

For a connector to a task tracker, for example, that would mean several projects with tasks in them, enough varied text that a search returns matches, and tasks that a write tool can update.

**4. Keep the credentials out of the developer portal.** The portal isn't the place for the test account's login details, so don't enter them there.

**5. Watch for the reviewer's email.** When a connector under Verified review needs sign-in, the reviewer writes to the developer by email to ask for test access. With the sample-filled sandbox account already in place, you can respond to that request right away.